How much should a ferry company's developer prepare before the recovery window for its timetable agents opens? His first estimate budgets disk for one database, on the idea that the backup overwrites the live one.

A restore in self-hosted Claude Managed Agents works differently. The backup loads into a second database, and the current database stays on disk until you delete it, so the server needs space for two databases. After the swap, the current one remains with `_upgraded` added to its name.

Two more preparations concern the release being returned to. The old release's archive and settings must be prepared, and idle cleanup must be turned off. If those were already done earlier in the rollback, they don't need repeating. He also needs the backup, its backup key, and `age` 1.4.0 or later.